A trainer named Dalia keeps an onboarding guide for new hires at a company with a third-party (3P) deployment of Claude Desktop. A new employee told her that the steps for finding a connector and a skill didn't match what was on screen, and she needed to know where those things had gone.

They are in Customize, on a single page. In 3P deployments, Claude Desktop v18.57950.1 (2026-12-08) changed Customize to one Plugins page that lists plugins, connectors and skills together. Someone looking for a connector or a skill on that version opens Customize and looks through the Plugins page, even though the page is named for plugins. Dalia can rewrite her guide so that all three kinds of item point to that one place.